A freelance developer named Tobias is reading through the partner-built Zoom plugin for Claude. He has found a file of guidance on live meeting media, but he cannot see how he is supposed to call it himself.

That file is the `zoom-rtms` skill, which covers Zoom Realtime Media Streams (RTMS), and it is marked as not invocable by the user. It lists trigger phrases instead. Part of its front matter reads:

```yaml
name: zoom-rtms
user-invocable: false
triggers:
  - "real-time media"
  - "rtms"
  - "raw audio"
  - "websocket media"
  - "live transcript"
  - "contact center voice media"
```

The skill also sets an order. It tells Claude to prefer `build-zoom-bot` first, then to use `zoom-rtms` for stream types, capabilities, and RTMS-specific implementation constraints. Tobias can start from `/build-zoom-bot`, the plugin's slash workflow for building bots, recorders, and real-time meeting processors.